**`connectTimeout` in Zoom Probe SDK snippets**

`connectTimeout` appears with different defaults in the code snippets of the Zoom Probe SDK docs and in those of the `zoom/probesdk-web` sample. The Probe SDK validation notes in the partner-built Zoom plugin for Claude, part of the GitHub repository anthropics/knowledge-work-plugins, record this as "timeout example variance" and group it with the other contradictions and drift indicators they found between the docs and the sample.